`saveComment(lineId)` is a function in the playground skill's diff review template, from anthropics/claude-plugins-official. It trims the value of the line's textarea, stores it in the `comments` object when it is non-empty, and deletes the entry when it is empty. It then calls `renderDiff()` to show the comment indicator and `updatePromptOutput()` to refresh the prompt.

```javascript
function saveComment(lineId) {
  const textarea = document.getElementById(`textarea-${lineId}`);
  const comment = textarea.value.trim();

  if (comment) {
    comments[lineId] = comment;
  } else {
    delete comments[lineId];
  }

  renderDiff(); // Re-render to show comment indicator
  updatePromptOutput();
}
```